**Q: Our cluster can't reach `api.anthropic.com`. Does that rule out running an MCP tunnel for Claude Enterprise there?**

No, this is one of the cases that your own certificates are meant for. Use them when you can't give a deployment access to `api.anthropic.com`, and likewise when you can't give it a setup token.

Under this approach you create the certificate authority (CA), and an Owner or Primary Owner adds it in claude.ai. The tunnel stack that you deploy then needs only a connect token of the two tokens, and it needs no access to `api.anthropic.com`. You can leave the proxy's server certificate to the stack's setup component, or issue and renew it yourself.